A two-person infrastructure team at a mapping startup wants a central checkpoint for all Claude Code requests. They have no such tool today and have sketched a weekend project to write their own forwarding server in front of their Google Cloud account.

They can skip the project and deploy Claude apps gateway. It is Anthropic's own gateway, meaning a proxy between Claude Code and a model provider. It is self-hosted, so the team runs it themselves, and it comes included in the `claude` binary. The upstream, the provider it forwards requests to, can be any of five:

* Amazon Bedrock
* Claude Platform on AWS
* Google Cloud
* Microsoft Foundry
* the Anthropic API

Google Cloud is on that list, so the startup can keep its provider. Gateway sessions do lose some capabilities, so the team should review the gateway's availability and limitations before deploying.